**`claude plugin eval` as a CI gate**

`claude plugin eval`, in Claude Code v2.1.269 or later, can gate plugin changes in CI:

```bash
claude plugin eval . \
  --trust-plugin \
  --json results.json \
  --threshold 0.8 \
  --model claude-sonnet-5 \
  --judge-model claude-haiku-4-5 \
  --no-publish \
  --max-cost-usd 20
```

The command skips the first-run trust prompt, writes `results.json` for archiving, passes cases that score at least 0.8, pins the agent and judge models, keeps the HTML report local and sets a cost ceiling. Fail the build on the exit code. Use `--trust-plugin` only for a plugin whose code and suite you'd run yourself.